AI Fluency for Scientists (beta), a Claude Academy course, is written for working scientists in the life sciences. That audience covers three kinds of researcher: those at the bench, those doing computational work and those in clinical work. The course has no prerequisite in AI, so a life scientist who has never worked with an AI tool can enroll and follow it from the first lesson.